**Worked example: from candidate screening to a multi-purpose outreach agent**

This example combines several recommendations from Anthropic's article "Building AI agents for startups" (November 3, 2025).

Suppose a founder is losing time to candidate screening. Anthropic lists exactly this situation among the high-impact problems that early-winning startups pick, alongside support requests piling up and lead qualification keeping sales teams from real prospects. The pattern it describes is to choose one such problem, the one whose automation would free up the company's most stretched resource.

Later the same startup needs help with marketing emails and investor follow-ups. It could build a separate tool for each. Anthropic advises against that and recommends foundational agent capabilities that tackle multiple problems. Its illustration is a single agent for personalized outreach, which can:

- send HR screening questions to candidates,
- draft customized marketing emails to potential customers,
- follow up with investors.

All three jobs rest on one skill, writing contextually appropriate messages, and the article says each use case improves how the agent does that.

As the startup moves toward larger challenges, its requirements will keep shifting. For that reason Anthropic recommends modularity from the start. A modular system lets the team swap components and add capabilities without rebuilding everything, whereas redesigning from scratch would waste the progress the team has made.